Tracked changes and OOXML details are advanced topics for a DOCX-processing skill, so its main file, SKILL.md, can give the basic editing instruction and point elsewhere for the rest:

```markdown
## Editing documents

For simple edits, modify the XML directly.

**For tracked changes**: See [REDLINING.md](REDLINING.md)
**For OOXML details**: See [OOXML.md](OOXML.md)
```

With this layout, Claude is meant to open REDLINING.md or OOXML.md only if the user needs the matching feature. Showing basics and linking to advanced content is Pattern 3 of progressive disclosure, titled "Conditional details," in the skill-creator skill of the anthropics/financial-services GitHub repository.